In the NIH/FDA protocol template that accompanies the clinical-trial-protocol skill in Anthropic's anthropics/healthcare repository, the example text on adverse event severity ends its description of the Severe grade with a caution: "Of note, the term "severe" does not necessarily equate to "serious"." Severe is the top level of the template's example Mild, Moderate and Severe scale, while serious adverse events are defined separately in the template under heading 8.3.2.